A startup making an automated refactoring service for mobile apps trims the stronger model's plans in its own code after they arrive, which does nothing to shorten what was generated. The service uses the advisor tool (beta, header `advisor-tool-2026-03-01`) on the Claude Messages API, where an executor model consults an advisor model mid-generation.

The direct control is `max_tokens` inside the advisor tool definition. It limits the advisor's total output per call, counting thinking and text together. In Python:

```python
tools = [
    {
        "type": "advisor_20260301",
        "name": "advisor",
        "model": "claude-opus-5-6",
        "max_tokens": 2048,
    }
]
```

Here Claude Opus 5.6 is the advisor and each consultation is held to 2048 tokens. The request's top-level `max_tokens` would not do this job, as it leaves advisor output unbounded. This option belongs to the Messages API; Managed Agents has no advisor `max_tokens` option.